**Hi! I've finished everything in Entra for the remote Microsoft 365 connector on Claude Desktop on 3P. Is it all self-service from here, or does Anthropic have to do something?**

Anthropic has one task. It maintains an allowlist of the tenant and client IDs permitted to call the connector service, and yours must be added. Email your Anthropic representative or open a support ticket with two values: your Directory (tenant) ID and the Application (client) ID of the desktop client app you registered for Claude Desktop.

Allowlisting is typically completed within two to three business days, so plan your rollout around that wait. Before the update, users can sign in, but the connector returns *Client application is not authorized for this resource*.